The owner of an online furniture shop wants to know whether paying more for her product-question assistant, built on the Claude API, would make it noticeably quicker, or whether tuning alone is enough. Her developer's single "best setup" number cannot separate the two.

The pair of results from a measured latency search can. Such a search compares many speed changes on an eval of the workload and reports two eligible setups side by side. One is the fastest that costs no more per task than the baseline, meaning the setup running today, and it shows what the changes deliver with no money added. The other is the fastest within the agreed cost limit per task. The gap between them is what the extra dollars buy. The developer recommends one and explains what would change that choice, and the owner decides; she may also pick another configuration.